Priya leads a small platform team and keeps telling new hires the same thing in chat: "cd into the payments repo, start Claude Code, and paste this prompt." She wants to hand them something they can either click or run.

A Claude Code deep link does this. It is a `claude-cli://` URL that opens Claude Code in a new terminal window, optionally with a working directory and a pre-filled prompt. Priya has two common ways to use it. She can write it as a Markdown link in a document such as a runbook, provided the platform showing that document allows custom URL schemes. She can also run it as a command from a shell script, alias or automation, for example on macOS:

```bash
open "claude-cli://open?repo=acme/payments&q=review%20open%20PRs"
```

In both cases the prompt waits in the input box until the person presses Enter.